The operations manager of a publishing house, Olu, is tired of being unable to adjust one editor's role in Claude without reshuffling groups in the company directory. He wants to pick roles person by person again, but he worries that everyone's current access will reset.

In a Claude Enterprise organization that uses SCIM provisioning (the Enterprise plan feature that syncs members and groups from an identity provider), group mappings enforce roles and seat tiers and block manual overrides. Disabling group mappings gives Olu back the ability to assign member roles and seat tiers manually. Existing members keep their current roles, so the editors stay as they are. New members are handled differently: each one is assigned the User role. If a new hire should have custom role permissions, Olu has to change that person's role to "Custom."